Every Monday, Priya, the only in-house litigator at a mid-sized logistics company, has to ask several outside law firms where each of her cases stands. Writing those emails by hand takes up her morning, and she wants them drafted for her and kept in one predictable place.

The Litigation Counsel Plugin (`litigation-legal`) in Anthropic's claude-for-legal GitHub repository is built for counsel who own many matters at once, most of them run by outside firms. Its command for this job drafts weekly status-request emails to outside counsel, abbreviated OC:

```
/litigation-legal:oc-status
```

The output goes into the `oc-status/` folder, so that is where Priya looks for the drafts. Like every output of the plugin, they are drafts for attorney review: she reads and verifies them and decides what gets sent.